Two threads that run side by side for the same ten seconds in a Claude Managed Agents session add ten seconds to the session's active time, not twenty, because overlap between concurrent threads counts a single time. That overlap-free duration is the basis on which the platform prices session runtime. It is reported as `active_seconds` in the `session.usage` event, the snapshot of a session's cumulative usage.